**Fedora or RHEL and the Claude desktop app**

A developer on Fedora or RHEL who wants Anthropic's desktop app won't find support for those systems yet, and the suggested alternative there is the command-line interface of Claude Code. The reason is distribution family: desktop support on Linux is currently limited to Debian-based systems, specifically Ubuntu from version 22.04 and Debian from version 12. This limit belongs to the Claude desktop app on Linux, which is in beta.